**Glossary for the claude.ai project tag endpoints (beta)**

These terms come up when choosing an ID for the project tag endpoints, which use the beta header `ce-project-tags-2026-10-09`.

**Classic project.** One of two kinds of claude.ai project; the other belongs to the new projects experience. Its ID can come from the spend CSV export, the Claude Enterprise Analytics API, or the Compliance API. When none of these yields it, a person with edit access to the project can tag it in claude.ai.

**`claude_project_id`.** A field in project tag responses. For a project in the new projects experience, its value is that project's `chan_` ID.

**Upgraded project.** The project in the new projects experience that an upgrade creates, carrying its own ID. The same upgrade archives the classic original.

**Archived classic project.** Possibly the leftover of an upgrade. If so, usage from chats and sessions begun before the upgrade continues to count under it and its tags.

**Protected project.** A project in the new projects experience that can be used only on a device that a person registered as trusted. Since an Admin API key is not bound to a device, asking for its tags produces the same `404` error that a deleted project produces. Its tags are retained, and no API identifies which projects are in this state.

**Linked organization.** A Claude organization under a parent organization. Project tag requests for it need that organization's own Admin API key.